**`usage_report/messages` with `bucket_width=1d` shows nothing for today, though we've been sending Claude requests since morning. What am I missing?**

Daily buckets on the legacy `GET /v1/organizations/usage_report/messages` report stop at the last UTC midnight, because a bucket appears only once it has ended. Switch to a finer width:

```
GET /v1/organizations/usage_report/messages?bucket_width=1h
```

Add that to your existing query, or use `bucket_width=1m`. This legacy report is the right choice for today's token usage. It lags by about 30 minutes, while the newer Usage and Cost Analytics API (beta) typically takes up to 4 hours and sometimes 24. With `1h`, the hour in progress stays hidden until it finishes.